**Q:** My project has no `.bashrc` yet. Am I right that srt still keeps a sandboxed command from creating one?

**A:** Yes. Anthropic Sandbox Runtime (srt) blocks its mandatory deny paths, the sensitive files and directories it always write-protects, even when they do not exist yet. The mechanism depends on the platform. On Linux, bubblewrap covers the missing path with a read-only `/dev/null`, or mounts an empty read-only directory at the first missing intermediate component. Those mount points appear on the host, and `cleanupAfterCommand()` removes them. On macOS, srt uses glob patterns, which cover existing files and new files alike.